**Two code paths, one conversation, one missing beta**

Picture an app with two functions that call the Claude API: one starts a conversation with server-side fallback (the beta that retries refusals on another model), and the other sends follow-up turns with no beta. If an early turn adds a `fallback` content block to the history, the follow-up function fails with a 400 `invalid_request_error` that reads:

```text
messages.{i}.content.{j}: Input tag 'fallback' found using 'type' does not match any of the expected tags: {tags}
```

Both functions have to send a `server-side-fallback` beta such as `server-side-fallback-2026-07-01`.